Wanting to test unreleased plugin work before Claude Enterprise picks it up, a developer at a camping-gear retailer copies the branch page's address from the browser, `/tree/release-candidate` included, and submits it. The request is refused with `400`.

The Plugins API's `validate_repository` takes the repository and the revision separately. `repository_url` is required and is the `https://` URL of a public repository on github.com, with no longer path. `ref` is optional and holds a branch name or a full 40-character commit SHA.

```python
client = anthropic.Anthropic()

report = client.organization.plugin_marketplaces.validate_repository(
    repository_url="https://github.com/example-org/claude-plugins",
    ref="release-candidate",
)
print(f"valid: {str(report.valid).lower()}")
```

If `ref` is left out of this Python call or is `null`, validation reads whichever branch a synchronization would read, which is usually the repository's default branch. The key needs `read:plugins` or `write:plugins`.